**Q: I want to know what I'm getting back from the Bio-Research plugin's CITE-seq pipeline. After quality control, what happens inside it?**

In the totalVI reference of the scvi-tools skill in Anthropic's Bio-Research plugin, `analyze_citeseq` saves counts to `layers["counts"]` and subsets to highly variable genes chosen with `flavor="seurat_v3"`. It calls `scvi.model.TOTALVI.setup_anndata` and trains with `max_epochs=200, early_stopping=True`. The joint latent space goes into `obsm["X_totalVI"]`, and the normalized RNA and denoised protein are stored too. Finally it computes neighbors on `X_totalVI`, a UMAP and Leiden clusters.

```python
model = scvi.model.TOTALVI(adata, n_latent=n_latent)
model.train(max_epochs=200, early_stopping=True)

adata.obsm["X_totalVI"] = model.get_latent_representation()
rna_norm, protein_denoised = model.get_normalized_expression(return_mean=True)
adata.layers["totalVI_normalized"] = rna_norm
adata.obsm["protein_denoised"] = protein_denoised

sc.pp.neighbors(adata, use_rep="X_totalVI")
sc.tl.umap(adata)
sc.tl.leiden(adata)
```